**Is `CLAUDE.md` the only way to customize Claude Code? I assumed anything beyond that meant writing longer prompts.**

No. Claude Code can be extended in five other ways: skills, hooks, MCP (an open standard), subagents, and plugins.

Skills and hooks differ in who acts on them. A skill, like your prompt or `CLAUDE.md`, is an instruction that the model reads and decides how to use. Claude usually follows it, but nothing guarantees that. A hook is deterministic: you configure it and Claude Code itself applies it, so it suits a rule that can't bend. A `Stop` hook, for example, can send Claude back to work in a run nobody is watching.

Subagents take on delegated work. They fit parallel tasks, noisy output you want out of the main conversation, and independent review, though each of those costs extra tokens.